The AI Fluency Index is Anthropic's measure of 11 observable behaviors across thousands of Claude.ai conversations. Its purpose is to understand how people develop skills for collaborating with AI. Anthropic presents it in "Anthropic Education Report: The AI Fluency Index", which is part of the "Collaborating with AI" collection on Claude Academy.